**Architecture decision record: adopt streaming for Claude Messages API calls across our deployments**

*Context.* Our gateway sends Messages API requests to several Claude models on more than one platform. We want responses delivered incrementally and need to know where that is supported.

*Mechanism.* Setting `"stream": true` on a request makes the response arrive as server-sent events (SSE). An event has an SSE name, such as `event: message_stop`, and a JSON payload with a `type` equal to that name.

*Platform findings.* Streaming is stable on the Claude API, Amazon Bedrock, Claude Platform on AWS, Microsoft Foundry, and Claude Models on Google Cloud, whether Anthropic managed or Google managed. It is also stable on Amazon Bedrock's `bedrock-runtime` endpoint, with one exception to note: that endpoint does not stream plain server-sent events.

*Model findings.* These models support streaming:

| Family | Model IDs |
|---|---|
| Opus | `claude-opus-5-6`, `claude-opus-5-5`, `claude-opus-5`, `claude-opus-4-8`, `claude-opus-4-7`, `claude-opus-4-6`, `claude-opus-4-5-20251101` |
| Sonnet | `claude-sonnet-5-6`, `claude-sonnet-5-5`, `claude-sonnet-5`, `claude-sonnet-4-6` |
| Haiku | `claude-haiku-5-5`, `claude-haiku-4-5-20251001` |
| Fable | `claude-fable-5-2`, `claude-fable-5-1`, `claude-fable-5` |
| Mythos | `claude-mythos-5-2`, `claude-mythos-5-1`, `claude-mythos-5`, `claude-mythos-preview` |

*Decision.* The gateway streams for any model in the table. Its plain SSE parser is not attached to `bedrock-runtime` traffic.

*Consequences.* Both 4-series and 5-series workloads can use the streaming path. Any route that targets `bedrock-runtime` needs separate handling from the parser that looks for `event:` name lines.